A Claude for Government tenant administrator may want a CSV copy of the table currently loaded on the tenant admin portal's beta **Analytics** page. When that table has one row per organization, the rows are in the **By organization** file, and the **Download CSV** menu offers no separate table export. Otherwise, for a range of up to 31 days, as many as 50,000 rows of the loaded table can be exported with the file named **This table**.